**Keeping state intact across Zoom Contact Center engagements**

A Zoom Contact Center integration should not count on there being one engagement forever, and a context-switch event should not wipe out a draft or the state of a chat workflow. Service and channel state belong separately to each active engagement, tracked by `engagementId`. These three points make up step 4, "Confirm Event/State Handling", of the Zoom plugin's Contact Center Web preflight runbook in Anthropic's knowledge-work-plugins repository on GitHub.